**Q: I build a fresh fallback state for each Claude request to keep things clean. Is that good practice?**

It defeats the purpose of the state. In client-side fallback, the beta SDK middleware that retries refused requests on models you list, the state object is the record of which model answered. A request that doesn't get the conversation's existing state has no such record to go on.

Suppose `claude-opus-5-6` is your first model and `claude-sonnet-5-6` answered turn two after a refusal. Unless turn three carries the same state object, it's sent to `claude-opus-5-6` again, and so is every later turn. Keep one state for the conversation and pass it with each of its requests.